`runner-egress.yaml` is the file that holds the Kubernetes runner egress policy for Claude Code's self-hosted Agent Proxy (public beta). It selects self-hosted runner pods labeled `egress: agent-proxy`, allows them outbound traffic only to the proxy on TCP 8443, and admits inbound traffic only from the monitoring namespace on TCP 8080, the health port.

```yaml
apiVersion: networking.k8s.io/v1
kind: NetworkPolicy
metadata:
  name: claude-runner-egress
  namespace: claude-runners
spec:
  podSelector:
    matchLabels:
      egress: agent-proxy
  policyTypes: [Ingress, Egress]
  ingress:
    - from:
        - namespaceSelector:
            matchLabels:
              kubernetes.io/metadata.name: <monitoring-namespace>
      ports:
        - port: 8080
          protocol: TCP
  egress:
    - to:
        - ipBlock:
            cidr: <proxy-ip>/32
      ports:
        - port: 8443
          protocol: TCP
```

Fill in the placeholders, then run `kubectl apply -f runner-egress.yaml` from a shell with access to the cluster.